**Two design choices in the Anthropic Java SDK puzzle me: no data classes, no checked exceptions**

*Evaluating it for our team. Are these deliberate or just gaps?*

Both are intentional. Data classes are avoided because adding a field to one is not backwards compatible, and the SDK doesn't want every new field to be a breaking change.

Checked exceptions are left out for several reasons. Handling them is verbose. They nudge developers to deal with errors at a level of abstraction where nothing can be done about them. Because of the function coloring problem, they are also tedious to propagate and work poorly with lambdas. They are widely regarded as a mistake in Java, and Kotlin omitted them for that reason.